**Q: I'd like one agent to split up a job and hand the pieces to other agents. Does Claude Managed Agents on Amazon Bedrock have something for that, and which arrangements can I choose from?**

The optional `multiagent` field of the beta Create Agent endpoint (`POST /anthropic/v1/agents`) configures this, and Amazon Bedrock offers one arrangement: `type: "coordinator"`. A request with any other type fails with a 400 error.

In the coordinator topology, the session's primary thread orchestrates the work by spawning session threads. Each of those threads runs an agent drawn from the `agents` roster, the list of agents that the coordinator may spawn.

```json
"multiagent": {
  "type": "coordinator",
  "agents": ["<researcher agent ID>", "<reviewer agent ID>"]
}
```